**Enterprise Frontier Safeguards (EFS)**

Enterprise Frontier Safeguards, abbreviated EFS, is an Anthropic offering that detects sophisticated misuse while staying compatible with zero data retention (ZDR). In this context, zero data retention means that neither Anthropic nor any cloud provider retains an enterprise's data. Anthropic announced on November 23, 2026 that EFS was in public beta.